Diego's team at an insurance firm runs Claude Managed Agents through Claude Platform on AWS. He found a command that fetches a session's threads from `api.anthropic.com` with a bearer token, but his shell holds AWS credentials.

On Claude Platform on AWS, the beta List Session Threads endpoint has a regional host, and curl signs the request with `--aws-sigv4`, taking the access key ID and secret through `--user`:

```bash
curl https://aws-external-anthropic.$AWS_REGION.api.aws/v1/sessions/$SESSION_ID/threads \
    -H 'anthropic-version: 2026-10-21' \
    -H 'anthropic-beta: managed-agents-2026-04-01' \
    --aws-sigv4 "aws:amz:$AWS_REGION:aws-external-anthropic" \
    --user "$AWS_ACCESS_KEY_ID:$AWS_SECRET_ACCESS_KEY" \
    -H "x-amz-security-token: $AWS_SESSION_TOKEN" \
    -H "anthropic-workspace-id: $ANTHROPIC_AWS_WORKSPACE_ID"
```

The session token travels in `x-amz-security-token`, and the workspace in `anthropic-workspace-id`. The region appears twice, once in the host name and once in the signing string.